**Keeping typed fields while dropping the recursion**

*An experienced user writes:* Product categories have subcategories, modeled with a recursive `$ref`. I want this tool callable from Claude's code, but I'd like real typed fields for the top levels. Possible?

*Answer:* Yes: unroll the recursion to a fixed depth. Write out the levels you care about, then cover anything deeper in the `description` of the innermost level.

```json
"input_schema": {
  "type": "object",
  "properties": {
    "name": {"type": "string"},
    "subcategory": {
      "type": "object",
      "description": "Deeper levels repeat this shape under a subcategory key.",
      "properties": {"name": {"type": "string"}}
    }
  }
}
```

Programmatic tool calling on the Claude API (code execution tool `code_execution_20260120` or later) refuses schemas containing a reference cycle, returning a 400 with `Circular $ref detected`. An unrolled schema has no cycle.